The `thinking` entry in the Claude Models API JSON for Claude Opus 4.8 (`claude-opus-4-8`) holds three flags:

```json
"thinking": {"supported": true, "types": {"enabled": {"supported": false}, "adaptive": {"supported": true}}}
```

The outer `true` says that Claude Opus 4.8 supports thinking. Under `types`, `adaptive` is `true` and `enabled` is `false`, so this model supports adaptive thinking but not the `enabled` thinking type. The entry lives inside the record's `capabilities` object.